Counting events is the wrong way to decide whether an Activity Feed export from Anthropic's Compliance API is whole. A sound check combines a full paginated traversal with the overlap or reconciliation pass that belongs to window polling (periodic reads between `created_at.gte` and `created_at.lt`). Volume misleads because some activity types track how each app loads content. A stretch of time with chat messages and zero view events is therefore not, by itself, a sign of loss. The types in question are the `claude_*_viewed` group, for example `claude_chat_viewed`.